Crisis helplines, such as those listed in Claude's crisis support resources, keep conversations with their personnel confidential. Generally, a helpline will not contact your family or anyone else. The main exception applies when a responder believes that there is an immediate, serious safety risk, and even in that case the responder typically tries to work with you first. Policies vary slightly from one helpline to another, so you are free to ask about them when you connect.